**Q: Where does my practice setting get saved after the ai-governance-legal setup?**

It is recorded in two places in the practice profile, the configuration file that the cold-start-interview skill writes for the ai-governance-legal plugin from Anthropic's claude-for-legal repository. The first is the `**Practice setting:**` line under `## Company profile`. The second is the structure of `## Governance team and escalation`, which is shaped by the setting you chose, such as solo or small firm, midsize or large firm, in-house, or government, legal aid or clinic. The practice profile is stored at this path:

```
~/.claude/plugins/config/claude-for-legal/ai-governance-legal/CLAUDE.md
```